An audit export at a chain of veterinary clinics, whose intake assistants run on Claude, is missing the buckets that were connected earliest. Only recent ones appear in the file.

The export reads Amazon S3 storage destinations for Enterprise Frontier Safeguards (EFS, in beta) through the Admin API, and it stops after the first response. The list is sorted newest first and holds 20 results per page by default, so older buckets sit on later pages.

Two query parameters fix this. `?limit=` raises the page size to as many as 1,000 results. `?page=` takes the `next_page` value from the previous response and returns the following page:

```
GET /v1/organizations/external_storage?limit=1000
GET /v1/organizations/external_storage?page=<next_page value>
```

The developer should pass each response's `next_page` back this way to collect every destination. The requests use the credentials from customer-owned storage setup.